Rampify's listing in the Claude marketplace says that Claude can turn what Rampify captures into written material in the tone of the user's company. Rampify is a plugin for SEO and AI search visibility, and the listing names three formats for this material: an exec memo, a slide outline or a Slack update.